During code review at a language-learning app, someone flags the string `agent_toolset_20260401` in an agent's configuration. The reviewer asks whether the digits are a leftover and whether the lesson-building agent's tools might shift underneath it after launch.

The digits are part of the name, and they answer the second question too. In Claude Managed Agents, the agent toolset, the bundle of prebuilt tools such as `bash`, `read` and `grep`, is a versioned, static resource. When the underlying tools change, a new toolset version is created instead. The `_20260401` suffix identifies one such version, so a developer always knows exactly what the agent is getting.

```json
{ "type": "agent_toolset_20260401" }
```

The suffix stays in the configuration as written. Note that this bare form enables all eight built-in tools, including `web_fetch` and `web_search`.